Untrusted text placed inside a prompt can contain an `@path` reference or a slash command, which could cause an unintended file read or command execution. The Claude Agent SDK for Python can turn off both the file expansion and the slash-command dispatch so the CLI receives user messages unchanged. Release 0.2.158 introduced the switch for this as `verbatim_prompts` on `ClaudeAgentOptions`, `False` by default. String and async-iterable prompts are both covered in `query()`, `ClaudeSDKClient.connect()` and `ClaudeSDKClient.query()`. CLI 2.1.248+ is needed; an older CLI results in a logged warning.

```python
ClaudeAgentOptions(verbatim_prompts=True)
```